Before handing a new slide-building tool to her team, a marketing lead at an asset manager wants evidence that it actually produces a working deck from the firm's PowerPoint template. The ppt-template-creator skill, which turns a user's template into a reusable skill and ships in the financial-analysis plugin of Anthropic's anthropics/financial-services repository, builds that check into its workflow. Step 6, titled "Create Example Output", tells Claude to generate a sample presentation to validate that the newly generated skill works, and to save that sample alongside the skill for reference. The step comes after the template has been copied to `assets/template.pptx` and the SKILL.md has been written, and before step 7, where the `skill-creator` skill packages everything into a .skill file.